**Finding the cloud session sharing control after the September 2026 move**

An admin of Claude Code on the web who looked on the Claude Code page for the control over sharing cloud sessions would no longer have found it there after release 2.1.273 on September 15, 2026. That release relocated it to Data and privacy, which also let Data and privacy admins manage it. The setting is labeled "Share cloud sessions".